**Q: Money Forward already uses Claude Code for coding, reviews and onboarding. Where did it say it wanted to take the tool next?**

In Anthropic's case study, Money Forward said it planned to extend Claude Code across the full software development lifecycle. The plan ran from product discovery and test generation to SRE (site reliability engineering) operations. It also included multilingual code explanations for the Japanese financial software company's distributed teams in Japan, India and Vietnam. These were stated as plans at the time of the case study. The uses it reported as already in place were full feature implementations, large-scale refactoring, pull request review automation and automated onboarding.